A brief presentation and then a period of live questions and answers: that is the order in which each monthly session runs when the Anthropic team and partners address Claude Startups members. The talk is kept short, and the Q&A after it takes place live. This format applies to each session of the series named Claude Startup Webinars.